**Q: I got a notification that someone else invited a person to my Claude artifact. I thought only the owner could send invitations?**

The owner can always be the inviter, but on Team and Enterprise plans they aren't the only one. Anyone with edit access to the artifact may send email invitations (a beta feature), and that includes Editors who were themselves invited from outside your organization.

The notification you received is expected. Claude tells the artifact's owner whenever another person invites someone or changes the access of an invited person. You can review those people in the artifact's Share menu, where you can change their access or remove them.